Network policy for a cloud environment comes in two types in the Anthropic Terraform provider: `limited`, which carries further settings such as `allowed_hosts`, and `unrestricted`, which has no nested attributes. Both are optional, and both sit under `config.cloud.networking` in the `anthropic_beta_environment` resource. Leaving the whole `networking` attribute out when updating the resource does not reset the policy, since the value already in place is kept.